`content_size_bytes` and `content_sha256` are two read-only attributes of the Anthropic Terraform provider's `anthropic_beta_bedrock_memory` data source that are always set, whichever `view` ("basic" or "full") the response uses. The first is a Number giving the size of the memory's `content` in UTF-8 bytes, and the second is a SHA-256 digest of those bytes. Because both are always present, a change to the memory can be detected without fetching its text.

```hcl
data.anthropic_beta_bedrock_memory.example.content_size_bytes
data.anthropic_beta_bedrock_memory.example.content_sha256
```